The `claude-code` Dev Container Feature, which installs the Claude Code CLI, has no options listed in its README. That README, in anthropics/devcontainer-features, contains an options table with columns for Options Id, Description, Type and Default Value, but the table has no rows. Its examples add the feature with an empty object as the value:

```json
"features": {
    "ghcr.io/anthropics/devcontainer-features/claude-code:1": {}
}
```